**`OTEL_METRICS_EXPORTER`**

`OTEL_METRICS_EXPORTER` enables the metrics signal when the Claude Agent SDK exports OpenTelemetry data. Metrics are counters for tokens, cost, sessions, lines of code, and tool decisions. Set the variable to `otlp` and also set `CLAUDE_CODE_ENABLE_TELEMETRY=1`. The flag `CLAUDE_CODE_ENHANCED_TELEMETRY_BETA`, which traces require, is not needed for metrics.

```python
OTEL_ENV = {
    "CLAUDE_CODE_ENABLE_TELEMETRY": "1",
    "OTEL_METRICS_EXPORTER": "otlp",
}
```